Fatima is tuning a prompt that sorts support tickets. She has twelve sample tickets, runs them again and again, and sees a score that beats last week's. She isn't sure whether another round of runs would tell her more, or whether the improvement is as large as it looks.

Two commands of Claude Code's `/claude-api` skill speak to those doubts: `hillclimb` and `build-eval`. Claude Code 2.1.359, released on January 5, 2027, improved both in two ways. They suggest more test cases when repeat runs won't help, and they warn that the reported gain may run high.

```
/claude-api hillclimb
```

If Fatima gets the suggestion, her next step is to add sample tickets instead of rerunning the same twelve. When she shares the result with her manager, she includes the warning that the reported gain may be higher than the real one.